The `ask` branch of the simple Python streaming loop for Claude Managed Agents custom tools waits on the developer's `approved_by_user` function, sends a `user.tool_confirmation`, and then runs `call_tool` if the answer was yes. Nothing in that sequence checks whether the call is still open. Should an interrupt close the call before the tool starts, for instance while a person is still deciding, the tool executes anyway. The async reference custom tool loop handles this situation.

```python
case "ask":
    approved = approved_by_user(event.name, event.input)
    # send user.tool_confirmation
    if approved:
        text = call_tool(event.name, event.input)  # runs even after an interrupt
```